**`connector_text`: meaning and replay rule**

`connector_text` names a content block for text that appears between tool calls in some Claude API responses. It gets special handling in server-side fallback (beta), where a `fallback` block marks the point at which another model took over. After a refusal partway through a stream, a `connector_text` block located before the last `fallback` block is omitted when the assistant turn is sent back. One located after that block is kept, like any other block there.